**Reaching undocumented response properties in the Anthropic Go SDK**

*The Go SDK hands me typed structs, so I assumed that anything undocumented in a Claude API response just gets thrown away. Do I have to write my own HTTP call to see it?*

No separate HTTP call is needed. With the Anthropic Go SDK, you access undocumented response properties by reading raw JSON as a string from the response struct, for example the `message` value that `client.Messages.New()` returns. There are three ways to read it, depending on scope. The name `my_field` below is a placeholder.

```go
// A property the struct doesn't define
fmt.Println(message.JSON.ExtraFields["my_field"].Raw())

// A property the struct defines
fmt.Println(message.JSON.ID.Raw())

// The entire response
fmt.Println(message.RawJSON())
```